**Do I need a separate tool runner per tool? One user message might need both a weather lookup and some arithmetic.**

A single runner is enough. The `tools` argument of the beta tool runner in Anthropic's SDKs is a list, and the runner executes each tool when Claude calls it. In the Python SDK, with `get_weather` and `calculate_sum` both defined through the `@beta_tool` decorator, pass them together:

```python
runner = client.beta.messages.tool_runner(
    model="claude-opus-5-6",
    max_tokens=1024,
    tools=[get_weather, calculate_sum],
    messages=[
        {
            "role": "user",
            "content": "What's the weather like in Paris? Also, what's 15 + 27?",
        }
    ],
)
for message in runner:
    print(message)
```

The runner also handles the request/response cycle and conversation state, so you don't route calls to the two functions yourself.